Setup finished without complaint, but Aisha, a QA tester, wants evidence before she starts the app. She is working through Anthropic's road trip planner quickstart and needs to confirm that everything was created and that the planning agent is linked to its reviewer.

The walkthrough gives two checks. First, `claude-lock.json`, the lockfile that `ant apply` writes, should list four resources: the environment, the vault, the reviewer agent and the planner agent. Second, she retrieves the planner and looks at its `multiagent` field:

```bash
ant beta:agents retrieve --agent-id "$(jq -r '.resources["./agents/roadtrip-planner.md"].id' claude-lock.json)" --transform multiagent
```

The `jq` expression pulls the planner's ID out of the lockfile. The output should show the reviewer's ID and version in the planner's roster.